**Q: Hex in Claude: what do I get back when I ask it something?**

You get answers to data questions, complete with interactive charts, tables and citations. That is how Anthropic described the Hex interactive connector when it announced the feature on January 26, 2026. An interactive connector is a tool that shows up inside the Claude conversation through MCP Apps, an extension to the Model Context Protocol (MCP). With Hex, you ask your data question in Claude and see the response there without switching tabs. Hex was one of nine tools that Anthropic listed as usable directly in Claude on that date.